Claude Opus 5.5 serves as the stand-in for Claude Opus 5.6 in Anthropic's cost estimate for legal summarization, which has no separate figures for the newer model. The substitution works as a guide because the two share prices: $4.00 USD per million input tokens and $20.00 USD per million output tokens. Token counts can differ between the models, so the Claude Opus 5.5 numbers are not an exact figure for Claude Opus 5.6.